The Anthropic SDK for Ruby is loaded in its getting-started example with two `require` statements, in this order: `require "bundler/setup"` first and `require "anthropic"` second. After these lines, the script creates a client for the Claude API with `Anthropic::Client.new`. The example follows installation, in which the `anthropic` gem is added to the application's Gemfile.

```ruby
require "bundler/setup"
require "anthropic"

anthropic = Anthropic::Client.new
```